The tenant portal's **Analytics** page was added, in beta, in Claude for Government release 2026.12.02.1. At that release it showed usage for every organization in the tenant and estimated spend on self-managed seat tiers, with totals for the organizations selected and CSV downloads. Release 2026.12.04.1 then changed the page to show the last 30 days of usage when it is opened from the menu.